A parser that rejects unfamiliar values is the wrong design for transcripts from GET `/v1/compliance/apps/sessions/remote/{claude_remote_session_id}/messages` in Anthropic's Compliance API. A control event may arrive with a kind the client has never seen, possibly with extra fields attached, and the right handling is to retain it instead of treating it as a failure. That kind is the `subtype` of a `type: "control"` block. New values may also appear in the block's `code`, `reason`, `scope`, `decided_by`, `approval_basis` and `caller_permission_mode` fields.